The use case registry is a table in the practice profile template of `ai-governance-legal`, the AI Governance plugin in Anthropic's claude-for-legal repository. It is extracted from the cold-start interview and extended as new use cases arise. Its columns cover the use case, its approval status, conditions or requirements, and the reason for a "Never". The example rows are placeholders that show "Conditional" and "Never" entries. A separate "Red lines" list records automatic nos that apply regardless of framing, each with its reason.